Element annotations and event annotations are two kinds of annotation that the TDengine IDMP Plugin for Claude treats as separate. When the job is reading or writing annotations on elements, the plugin has a dedicated skill that does so without mixing them with the event kind. The Claude marketplace listing calls that skill `idmp-annotation`.